A developer adding chat to a Zoom Video SDK for Web application, with messages, history, privileges and file transfer, can find worked JavaScript examples in `skills/video-sdk/web/examples/chat.md`. The file belongs to the video-sdk skill of a Claude plugin whose purpose is planning, building and debugging Zoom integrations. That plugin is the partner-built Zoom plugin, published in the anthropics/knowledge-work-plugins repository on GitHub.